No automatic retry follows when a rate limit blocks a scheduled deployment in Claude Managed Agents (beta header `managed-agents-2026-04-01`) from creating a session. A job that fires once a day and is rate-limited on Tuesday gets its next scheduled attempt on Wednesday. Rate limits that a running session meets on its own API calls are separate, and the session deals with them. The blocked trigger appears at once in the deployment run history with `error.type` set to `session_rate_limited_error`.